**Q: I help maintain an MCP SDK. Ours emits -32002 for unknown resource URIs. What were SDKs asked to do?**

Change it to `-32602`. The first step in the migration path of SEP-2164, the Model Context Protocol (MCP) proposal created on 2026-01-28 to standardize this error, says SDKs should update their resource-not-found code to `-32602` (Invalid Params). The error portion of the response then looks like this:

```json
"error": {
  "code": -32602,
  "message": "Resource not found",
  "data": {
    "uri": "file:///nonexistent.txt"
  }
}
```

The proposal also says `data` SHOULD include the `uri` that wasn't found. SEP-2164 is Final and kept as a historical record, so confirm against the current MCP specification and changelog before shipping.